A training coordinator at a city agency is updating the onboarding slides for new analysts. An older slide tells staff to pick between different places in Anthropic's app depending on the kind of task, and she can no longer find one of the names it mentions.

The missing name is Claude Cowork. Anthropic announced that Claude Cowork is now just Claude, so users don't have to choose where to get work done. Anthropic presents the change as a simpler experience, and says the update is available in Claude for Government, its FedRAMP High authorized product for U.S. federal, state and local agencies. For her slides, she can drop the step about choosing Cowork and refer to Claude alone. Anthropic's government page links to more detail on how Claude Cowork changed.